# Questions and answers: the enterprise proposal example in Brand Voice

**Where does the example appear?**
It is in before-after-examples.md, a reference file of the brand-voice-enforcement skill in the Brand Voice plugin. Tribe AI built the plugin for Claude Cowork, and it lives in the partner-built folder of anthropics/knowledge-work-plugins on GitHub. For each content type, the file pairs a generic version with a brand-voice-enforced one and adds annotations on what changed and why.

**How does the enforced executive summary begin?**
The generic text starts "We are pleased to submit this proposal for your consideration." The rewrite starts with the client's own metrics:

```
[Company] processes 2,400 leads per quarter with a 12-person sales team.
Current pipeline-to-close conversion sits at 18% — below the 24% benchmark
for enterprise SaaS at your ARR stage.
```

**What else changes?**
Filler language is gone, so each sentence carries information. Outcomes are given as specific numbers, and the implementation timeline is clear: "Implementation takes 3 weeks. ROI breaks even at week 6."

**What tone does it take?**
The annotations rate three tone settings. Formality is high, with structured and precise language. Energy is medium, described as measured confidence and not hype. Technical depth is high, since the summary names specific features (buying signals and tech stack analysis) and includes ROI math.

**Are the figures real?**
They are not. The company in these examples is a fictional B2B SaaS business used for illustration. The file directs Claude, when it enforces a brand voice, to replace all data points, product names and metrics with data from the user's actual brand guidelines and context.